**Are Claude API ramp limits only for certain models? And is it one combined token number?**

No model is exempt by default: a ramp limit, which caps how quickly your organization's token usage on a model may grow, can apply to any model. It also isn't a single combined figure, because input tokens and output tokens are counted separately.

Speed matters as well. Fast mode requests, the ones sent with `speed: "fast"`, have ramp limits of their own, distinct from those for standard-speed usage of the same model. If you plan to shift heavy traffic on a model from standard speed to fast mode, treat it as new growth and increase it gradually.